**`thread_not_found` for running and late results alike**

`thread_not_found`, a 404 error on Claude Messages API message threads, is expected for both kinds of async tool result, running and late, in two cases. The first is a result for a tool that a `tool_addition` block defined (mid-conversation tool changes, beta). The second is a result sent after a response with an unfinished server tool call, MCP connector call, or run of Claude's code. Recover by replaying the conversation with the result in a new create request.